**I'm writing a config validator for `clear_thinking_20251015`. What should it accept for `keep`, and what default should our team choose?**

Accept two forms. One is the object `{"type": "thinking_turns", "value": N}`, which keeps thinking blocks from the last N assistant turns; reject any N that isn't greater than 0. The other is the bare string `"all"`, which keeps every thinking block. This applies to thinking block clearing in the Claude API context editing beta (`context-management-2025-06-27`).

Your team's choice depends on what is scarcer. Kept blocks preserve the prompt cache, so `"keep": "all"` maximizes cache hits. Cleared blocks free up context window but invalidate the cache where the clearing occurs, so a turn count suits workloads that need the room.